`claude-sonnet-5-6` takes the executor role and `claude-opus-5-6` the advisor role in the Go SDK example for the Claude API's advisor tool (beta). The executor is the request's top-level model, and the advisor is the model named on the tool. The tool's rule is that the advisor model must be >= the executor model, and a request with an invalid pair gets a 400.

```go
Model: "claude-sonnet-5-6", // executor
Tools: []anthropic.BetaToolUnionParam{
    {OfAdvisorTool20260301: &anthropic.BetaAdvisorTool20260301Param{
        Model: "claude-opus-5-6", // advisor
    }},
},
```